**Stopping Claude from following links returned by my own tools**

*My app gives Claude a few tools that run on my side, and their output often contains links. With web fetch on, those links become fetchable. How do I prevent that in the Messages API?*

URLs in client-side tool results normally count as a source that the web fetch tool may use. The optional `url_sources` parameter changes that. Set `client_tool_results` to type `none`:

```json
{
  "type": "web_fetch_20250910",
  "name": "web_fetch",
  "url_sources": {
    "client_tool_results": { "type": "none" }
  }
}
```

Claude then can't fetch a URL that appears only in client-side tool results. The word "only" matters: the setting removes your tools' output as a source, so it targets links that show up there and nowhere else eligible.